A chief technology officer preparing remarks for her board wants to explain why fixing security bugs has become urgent and how an AI developer views the outlook. In the guide "Using LLMs to secure source code" (May 27, 2026), which describes securing code with Claude Opus, Anthropic stated its belief that it is getting easier for models to find and exploit vulnerabilities in code. It concluded that the defenders' job is to find and fix the vulnerabilities in their own code before adversaries exploit them. Anthropic called the work "critical and high stakes," and added that, done right, it is "the start of a larger, more hopeful shift" toward finding and fixing vulnerabilities before attackers exploit them.